Deloitte's 2026 Life Sciences Outlook is a survey of 280 biopharma and medtech leaders. As reported in the foreword of Anthropic's Claude Science product guide, it found that 78% of those leaders expected AI to play a central role in driving major change that year. Adoption in practice trailed that expectation: only 14% reported full implementation of AI tools into daily workflows, and another 40% were still working toward it.